# What the claude-md-improver Skill Allows Into a CLAUDE.md File

Anthropic's claude-plugins-official repository on GitHub contains a plugin called CLAUDE.md Management (`claude-md-management`), a set of tools for maintaining CLAUDE.md files, the project memory that later Claude sessions rely on. One of its tools is the claude-md-improver skill, which audits these files against the current state of a codebase. The skill comes with a reference file, `update-guidelines.md`, that covers four matters: which content to add, which to leave out, how to present a proposed change, and how to validate it.

A single principle governs the guidelines: "Only add information that will genuinely help future Claude sessions." The reason given is that the context window is precious, so every line in the file must earn its place.

Five kinds of content are named as worth adding:

1. Commands and workflows that were discovered
2. Gotchas and non-obvious patterns
3. Package relationships
4. Testing approaches that worked
5. Configuration quirks

Four kinds are named as content to keep out:

1. Obvious code information
2. Generic best practices
3. One-off fixes
4. Verbose explanations

The first list collects knowledge about a particular project that a later session could use. The second list collects text that takes up room in the context window without giving that session much help, whether because it is already evident, applies to every project, concerns a problem that will not return, or runs longer than needed.